A blocked report that admits no requirement could be found counts as complete and honest, while a report that asserts a made-up requirement does not. That is the position taken for nonconformance reports in the claude-for-manufacturing plugin from Anthropic's claude-plugins-official repository. If the dimension, spec, clause or customer requirement genuinely cannot be located, the report keeps `requirement_cited` null, records `requirement_not_locatable: true` and is marked as blocking. The plugin's NCR contract sets out this procedure and forbids inventing a requirement.